**When my review bot gets input it can't handle, it writes paragraphs explaining why. Is there a cheap way to make it bail out?**

Use a stop sequence as an early exit. On the Claude API, a stop sequence is a string you register so that generation ends when the model emits it. Pick a sentinel such as `<CANNOT_REVIEW>`, register it as a stop sequence, and tell the model when to produce it:

```
If you cannot review this input, output <CANNOT_REVIEW>.
```

The model then stops at the sentinel instead of spending tokens on an explanation. The exit is content-aware: it fires on the model's judgment that it cannot proceed, whereas `max_tokens` cuts off at a fixed count regardless of what is being written.